# Troubleshooting: Claude Code self-hosted sessions on Amazon Bedrock or Agent Platform

These entries apply to Claude Code self-hosted environments (public beta, Team and Enterprise plans) whose runners, the processes that execute cloud sessions, send model requests to Amazon Bedrock or Google Cloud's Agent Platform.

**It is unclear which provider a session uses.** Inspect from within a session, because a host shell is a different process. Ask Claude to run:

```bash
env | grep -E 'CLAUDE_CODE_USE_(BEDROCK|VERTEX)'
```

`CLAUDE_CODE_USE_BEDROCK` or `CLAUDE_CODE_USE_VERTEX` set to `1` shows that the variable got through. Nothing printed means neither did. When both are printed, Amazon Bedrock wins.

**A session behaves differently after resuming or being requeued.** Sessions are assigned to an environment rather than to one runner, so the session may now be on another runner. Compare the runners' provider settings and make them identical across the environment.

**A session stalls for a long time with no error.** Check whether your egress rules admit the provider's endpoints. When sessions cannot reach them, Claude Code's retries can continue for hours before the session reports a failure.

**An instance profile is attached, yet Claude Code has no credentials.** An instance profile is served from the cloud metadata endpoint. Denying sessions that endpoint outright also denies Claude Code whatever it serves. Switch to a file-based web identity, such as IAM Roles for Service Accounts (IRSA) on Amazon EKS or a Workload Identity Federation credential file, which works without the endpoint.

**Model calls work at first and fail late in a long session.** The session may have outlived its credential. Credentials exported by a wrapper script (the executable set with `--exec-path`) keep their original values while Claude Code runs. Use a self-renewing method such as a file-based web identity.

**Requests are signed by an unexpected AWS identity.** Claude Code reads AWS credentials from its environment and can use ones the wrapper exported for other purposes.